Someone starting on organization management for Claude Platform usually asks how to authenticate and how to work from an SDK or the CLI; those answers are in the Admin API guide at `https://platform.claude.com/docs/en/manage-claude/admin-api.md`. Questions about what parameters an endpoint takes, what it returns, and how results are paginated belong to a different page, the Admin API reference at `https://platform.claude.com/docs/en/api/admin.md`.